# Project Memo: Piloting Claude for the Support Queue

**To:** Support platform engineers
**Subject:** Interface and acceptance plan

Our queue is sorted today by a traditional ML classifier. The pilot will test Claude on the same job, based on Anthropic's Python SDK example for ticket routing.

**Interface.** That example defines a function with one string parameter and two results, a one-sentence summary and an intent (the ticket's category):

```python
def classify_support_request(ticket_contents):
    ...
    return summary, intent
```

This shape is meant for teams without an existing ML automation. Anthropic's advice for a team that has one is to follow its signature instead, so our wrapper around the Claude call will take the inputs and return the outputs that the current classifier does.

**Where we test.** Reading a prompt does not tell us how well it works. We will deploy it in a test production setting and run evaluations there, using test cases drawn from historical tickets and prepared before the run.

**What we measure.** The example evaluation tracks two metrics, accuracy and cost per classification, and we will adopt both. They are not a closed list. If another factor matters to the support leads, we might need to assess Claude on that axis too, so please raise candidates now.

**How we decide.** Success criteria and thresholds get agreed first, and the evaluation results are then held against them. The prompt is production ready only when it meets them. We have scheduled revision time after the first run, since prompting often requires testing and optimization to reach that point.